To see the version history of a Plugin in a Claude Enterprise organization, send a GET request to that Plugin's `versions` path. The Plugin is identified in the URL by its ID, a string that begins with `plugin_`, and the results start with the most recent version. This Claude Plugins API call, `GET /v1/organizations/plugins/{plugin_id}/versions`, is named List Plugin Versions. It is unavailable where HIPAA readiness is enabled and in Claude Platform (Claude Console) organizations.